**The deal-screening skill in Claude for Financial Services**

Anthropic's GitHub repository anthropics/financial-services collects reference agents, skills and data connectors for financial-services work. Its skills are bundled into vertical plugins, and the private-equity plugin includes one named `deal-screening`. A skill here is a SKILL.md file of instructions that Claude follows for a given task.

The job of `deal-screening` is to take inbound deal flow and test it quickly against a fund's investment criteria. Inbound material means CIMs (confidential information memoranda), teasers and broker materials. From these the skill pulls out the key deal metrics, applies a pass/fail framework and produces a one-page screening memo.

Four steps make up the workflow. Claude begins by extracting the facts of the deal. It then screens those facts against the fund's criteria. The third step is a quick assessment, and the fourth is the output itself. That output is limited to a single page and is written to be suitable for sharing with partners or for a quick screen by the IC, the fund's investment committee.

Among its notes, the skill puts speed first: "Speed matters — screening should take minutes, not hours". The repository's README also sets a limit on how any output should be used. Nothing in the repository is investment, legal, tax or accounting advice, the agents draft analyst work product for review by a qualified professional, and every output is staged for human sign-off.